**Picking an install method for a first MCP tunnel**

If you have never exposed private Model Context Protocol (MCP) servers to Claude Platform through a tunnel, begin locally and leave production for later. The fastest route pairs a sample MCP server with Docker Compose, and it is the MCP tunnels quickstart. After that, the target decides the tool: Kubernetes calls for Anthropic's Helm chart, and one VM or a local test calls for Docker Compose. MCP tunnels are in research preview.